A rule older than 12 months may no longer be in force. The same doubt attaches to a politically contentious final rule, because major rulemakings often face challenges, and to a rule whose applicability or compliance date is over 30 days past with nothing confirming it wasn't delayed. Claude is told to watch for these three red flags before it measures any rule against an organization's policies. They make up Step 0, the rule-status check, in the workflow of policy-diff, a skill of Anthropic's regulatory-legal plugin in claude-for-legal.